# How to add an auto mode allow rule in Claude Tag

Sessions in Claude Tag for Slack run in auto mode. In this mode, Claude's permission checker looks at each action before Claude takes it and can flag the action or stop it. If the checker stops work that your team considers routine, you can approve that work ahead of time with an auto mode allow rule on a scope, meaning a channel, a workspace, or the whole organization.

## Steps

1. Open **Claude's access > Channels** at `claude.ai/admin-settings/claude-tag?access=channels`.
2. Open the page of the scope to change: a channel, a workspace, or **Slack** for the entire organization.
3. Switch to the **Advanced** tab and find **Auto mode allow rules** under **Sessions**.
4. Select **Add rule** and write the rule.

Editing this list takes the same admin access as the other settings on that scope's **Advanced** tab.

## Writing the rule

A rule is a single plain sentence that describes work you approve in the scope. For example:

> Deploying to our staging cluster from a session in this channel is a normal, approved workflow.

The sentence can run up to 1,024 characters, and one scope accepts up to 50 rules.

## Before you save

After the rule exists, Claude performs the named action in every channel the scope covers, and nobody approves it at the time it runs. State the tool, the action, and the environment that the rule allows. When a rule unlocks a sensitive system, add it to the narrowest scope that needs it.